**Q: I administer Claude Code for our organization. Am I right that one of our own plugins can hand an event back to user-installed plugins even with sec-default on, provided ours sits above it?**

Yes. The sec-default mod keeps many events away from the user tier, where the plugins a person installs sit. An organization's plugin seated above sec-default in the `prepend` tier can reopen an event by calling:

```js
next.to(e, "user")
```

With that call, sec-default is a peer below your hook and is skipped. Seating order decides the outcome: a plugin seated below sec-default reopens nothing, because sec-default's floor at the `append` tier wins.